**Example triggers for `user_profile.program_status_updated`**

`user_profile.program_status_updated` goes out from Anthropic on occasions such as these, for a platform offering Enterprise Frontier Safeguards (EFS) on Claude Platform:

- Anthropic approves a customer.
- Anthropic withdraws an approval.
- One of the customer's EFS features becomes `inactive`.
- The platform has ended EFS for a customer.

These are examples and not a complete list. The webhook event claims only that the status might have changed, so the user profile's `programs.efs` field (`Programs.Efs` in C# and Go) can look exactly as it did before the event arrived.